**Q: I believed message threads were strictly opt-in, but I hear Claude's beta tool runner uses them unasked. Where's the off switch in each SDK?**

You heard right: the SDK's beta tool runner uses a message thread (beta header `message-threads-2026-08-12`, a conversation kept on the server for a short time) by default. You turn that off when you create the runner:

| SDK | Runner without a thread |
| --- | --- |
| Python | `tool_runner(..., thread=False)` |
| TypeScript | `toolRunner({ ..., thread: false })` |
| C# | `ToolRunner(parameters, tools, thread: false)` |
| Go | `BetaToolRunnerParams{DisableThread: true}` |
| Java | `ToolRunnerCreateParams.builder().thread(false)` |
| PHP | `toolRunner(..., thread: false)` |
| Ruby | `tool_runner(..., thread: false)` |

Go is the odd one out: you set `DisableThread` to `true`, while the other six set `thread` to false.